Two questions need answers when a Telegram bot feeds a Claude Code session: who gets through, and how replies are sent. The Telegram plugin (`telegram@claude-plugins-official`) answers the first with `dmPolicy` for unknown DM senders, `allowFrom` for permitted users, `groups` for enabled groups and `mentionPatterns` for text that counts as a mention. Delivery is covered by `ackReaction` for the receipt reaction, `replyToMode` for threading, `textChunkLimit` for the split threshold and `chunkMode` for the split strategy. All eight are top-level keys of one file, `~/.claude/channels/telegram/access.json`.